**Which stop conditions does the Go tool runner handle for me?**

*I've maintained a hand-rolled Claude tool loop for a while and I'm moving to the Go SDK's runner. My loop has special cases for paused turns and truncated tool calls. Do I port them?*

The beta tool runner (`BetaToolRunner`) in the Anthropic Go SDK covers both cases.

First, it resumes a `pause_turn` by itself. That stop reason appears when a server-side tool hits its iteration limit, and a manual loop has to check for `anthropic.StopReasonPauseTurn` and re-send the request to continue. The runner does that resuming without code from you.

Second, it doesn't run a tool call that `max_tokens` cut off. If the response reaches the output token limit partway through a tool call, the runner does not execute that call.